**Are tool results matched to calls by tool name?**

*Suppose Claude asks for `get_weather` twice in one turn. Which answer goes with which?*

The Claude API matches them by ID. Each `tool_use` block (one tool call) has its own unique `id`, and the `tool_result` block that answers it copies that value into `tool_use_id`. The other two fields do different jobs: `name` tells your code which tool to run, and `input` is the object you pass to it, conforming to the tool's `input_schema`.

The call:

```json
{
  "type": "tool_use",
  "id": "toolu_01A09q90qw90lq917835lq9",
  "name": "get_weather",
  "input": { "location": "San Francisco, CA", "unit": "celsius" }
}
```

Its answer:

```json
{
  "type": "tool_result",
  "tool_use_id": "toolu_01A09q90qw90lq917835lq9",
  "content": "15 degrees"
}
```

A second `get_weather` call carries a different `id`, and its result references that one.